**Q: While setting up the iMessage channel in Claude Code, macOS popped up an access request with my IDE's name on it. I expected it to say Claude. Is that a bug, and should I accept it?**

It's expected, and you should click **Allow**. The iMessage channel (a research preview plugin that pushes your texts into a running Claude Code session) reads the Messages database at `~/Library/Messages/chat.db`, which macOS protects. The first time the channel's server reads that file, macOS asks for access.

The prompt carries the name of whichever app launched Bun, the tool that runs the pre-built channel plugins. Depending on where you started Claude Code, that could be Terminal, iTerm, or your IDE. If you decline, the server exits immediately with `authorization denied` until you grant Full Disk Access manually.